**Q: With Anthropic's sentry-autofix quickstart, my understanding is that a person still merges the fix, and the Sentry issue isn't resolved just because a PR was opened. Is that right?**

Yes, on both counts. In sentry-autofix, a Claude Managed Agents quickstart in anthropics/claude-quickstarts, the pull request carries a `Fixes` line naming the Sentry issue by its short ID. The README's example is `Fixes SHOP-1A`. You review that pull request and merge it yourself. Sentry resolves the issue later, when a release contains the merge commit. The order is therefore pull request, human review, merge, release, and only then a resolved issue in Sentry.